While onboarding a batch of new hires, a desktop engineer sees an unfamiliar executable, `claude-make-data-folder.exe`, appear in her endpoint alerts. It runs for the newcomers but not for colleagues who have used Claude for months.

The program is part of Claude Desktop on third-party (3P). The app runs it to create the application-data directory for a user who has no data yet. This happens in Claude Desktop 7.37095.0 or later, on Windows 10 version 21H2 or later and on Windows Server 2022. It doesn't apply to the Microsoft Store package.

She can verify the file by two details: it is in the installed app's `resources` folder, and its publisher is `Anthropic, PBC`. Blocking it has a lasting effect, because the app then keeps that user's data inside the app package, and allowing the program later doesn't move it.